**Which `status` value closes an async call? I can't find a "done" or "completed".**

You don't need a special closing value. Async tools on the Claude Messages API, which let your application answer a slow tool call immediately and deliver the outcome later, draw the line at a single value. A `tool_result` block with `status: "running"` is a running result, and it leaves the call open. Every other `tool_result` block is a final result, and it ends the call. So when your data export finishes, send its output in a `tool_result` block that isn't marked `"running"`. Watch the reverse case too: an interim message that lacks `status: "running"` ends the call even though the export is still in progress.